Multi-step tasks in Claude Cowork draw more heavily on your usage than a quick question does. Examples include tasks that run code, create files, or work with your connected apps and browser. The reason is that each step Claude takes uses tokens. You can see how much you have consumed in Settings > Usage.